What exactly gets edited when a security review asks that pods stop reaching Anthropic directly? A developer at a sheet-music publisher faces that question for a catalog MCP server behind a running Claude Enterprise MCP tunnel stack on Helm, where the forward proxy was earlier added under `mcpServers` in the egress policy.

Two keys in `values.yaml` change. `networkPolicy.egress.anthropic` receives the forward proxy's IP ranges and port, which points the Anthropic rule at the proxy. From `networkPolicy.egress.mcpServers`, the forward proxy's temporary entry is deleted, while every other entry stays. The change is then applied to the running stack.

Because this closes the direct route, timing matters. Each pod must first pass the tunnel client's `doctor` check: both `relay.anthropic.com` hostnames need a `path` line naming the forward proxy and an `auth` line starting with `OK`.